**Browser tools stop working after a quiet stretch**

In a long Claude Code session with Chrome connected, a period of inactivity can leave Claude's browser tools unresponsive. The connection to the Claude in Chrome extension has dropped, and the way to restore it is inside the session: type `/chrome` at the Claude Code prompt and choose "Reconnect extension" from the menu. If the tools still don't come back and Claude Code is older than v2.1.290, update Claude Code.